**How to start a logging run with `crm-autopilot` when HubSpot may be new**

These steps follow the gotchas reference of `crm-autopilot`, a skill in Anthropic's small-business plugin. A portal here means the owner's HubSpot CRM, and resolution means matching an activity such as a call to a contact and a deal.

1. **Check the counts first.** This is Step 3 of the skill. A brand-new portal returns zero contacts and zero deals, so each resolution step "fails" in a way that reads like a data problem. Left unchecked, the skill starts proposing contacts and deals, and the CRM ends up seeded by a logging run instead of by the owner's own setup.

2. **Do not substitute the `onboarded` flag for the counts.** The flag returned by `get_user_details` reports whether HubSpot's guided setup ran. It says nothing about data, and a portal full of contacts can still report `onboarded: false`.

3. **If nothing is there, raise it as a setup question.** The reference's Good example has Claude say: "Your CRM has no contacts or deals yet — it looks brand new. I can keep this call log in the spreadsheet CRM until it is populated (on HubSpot, I can also start its own setup). Which?"

4. **When an activity does get written to HubSpot, summarize it.** Activities are meant for fast scanning and are not a transcript archive, so a full email thread should not be pasted into the body. The reference calls a pasted 12-message thread useless and a three-sentence summary of what was agreed actionable. That summary names the decisions, the numbers and the next step.